An operations engineer at a logistics firm has been asked to write a script that keeps track of the credentials her company uses to call Claude. Before she starts, she wants to know which actions she can automate at all.

The Claude API's beta organization API has an API keys resource with six endpoints, all under `/v1/organizations/api_keys`. They cover listing keys, looking one up, updating one, and switching keys on or off:

```
GET  /v1/organizations/api_keys                        List API Keys
GET  /v1/organizations/api_keys/{api_key_id}           Retrieve API Key
POST /v1/organizations/api_keys/{api_key_id}           Update API Key
POST /v1/organizations/api_keys/{api_key_id}/enable    Enable API Key
POST /v1/organizations/api_keys/{api_key_id}/disable   Disable API Key
POST /v1/organizations/api_keys/{api_key_id}/revoke    Revoke API Key
```

List and Retrieve use GET, and the other four use POST. Every endpoint except List targets one key, identified by `{api_key_id}` in the path. Her script can be organized around these six operations.